# Why a Kubernetes token becomes an Entra token before it reaches Anthropic

Workload Identity Federation (WIF) lets a workload call the Claude API by exchanging a signed identity token for a short-lived Anthropic access token. For pods on Azure Kubernetes Service (AKS), the Microsoft Entra route is Entra Workload Identity, which links a Kubernetes service account to a user-assigned managed identity.

The route has a complication. Kubernetes projects a service account token into the pod, but the cluster's OpenID Connect (OIDC) issuer signs it. Entra did not issue it, so a pod on the Entra-mediated route needs two hops:

1. The pod reads the projected token from the path stored in `AZURE_FEDERATED_TOKEN_FILE`. It redeems that token with a federated `client_credentials` grant at `https://login.microsoftonline.com/<TENANT_ID>/oauth2/v2.0/token` and receives an Entra-issued access token.
2. The pod hands the Entra access token to the Anthropic SDK as the identity token. The SDK exchanges it at `POST /v1/oauth/token`.

The Entra token from the first hop has the same claim shape as a managed identity token fetched on a VM or on App Service. Its lifetime is different. By default a `client_credentials` token gets a random window of 60 to 90 minutes between `iat` (issued at) and `exp` (expiry), while managed identity tokens span up to 24 hours.

The first hop can be dropped. With WIF for Kubernetes, the pod sends its projected service account token straight to Anthropic. The trust relationship then changes: the issuer registered with Anthropic is the AKS cluster's OIDC issuer, and the Entra tenant is not the registered issuer on that route.